**Q: I watch for non-200 statuses to catch failed web fetches on the Claude API, and the alert never fires. Why?**

A failure inside the web fetch tool does not change the HTTP status. The Claude API answers with 200 and puts the error in the response body, inside the `web_fetch_tool_result` block where the fetched page would otherwise be:

```json
{
  "type": "web_fetch_tool_result",
  "tool_use_id": "srvtoolu_a93jad",
  "content": {
    "type": "web_fetch_tool_result_error",
    "error_code": "url_not_accessible"
  }
}
```

That error result is passed to the model, and the turn continues. To detect failures, go through the response's content blocks, find each `web_fetch_tool_result`, and check whether `content.type` is `web_fetch_tool_result_error`. If it is, log `error_code`. Successful fetches have `content.type` equal to `web_fetch_result`.